**Q: How does Claude help Anthropic's lawyers mark up contracts?**

Anthropic calls this workflow contract redlining. Comparing contract versions and recommending fallback language is time-consuming work, according to Anthropic's guide "How Anthropic's Legal team uses Claude," and Claude now handles those steps for the legal team. It compares document versions in Google Docs and Microsoft 365, highlights the changes between them, and recommends language from the company's commercial playbook. As with the team's other Claude-powered workflows, a lawyer reviews the work before anything moves downstream.